**Q: I heard Vercel was early to building skills for Claude. Is that true, and why would a hosting company bother?**

That's right. Vercel was one of the first companies to build a skill for Claude's directory. The skill is called Deploy to Vercel, and Vercel shipped it for Claude Code and Claude Desktop so that people can go from prompting to a full production app deployed on Vercel. Andrew Qu, Vercel's Chief of Software, gave two reasons for moving early. Vercel has always wanted to shorten the time from idea to production. He also said people already do most of their creative process in Claude, so it made sense to meet them there and let them deploy directly from Claude to Vercel.